# Which Claude Code event answers your question?

Claude Code's OpenTelemetry export separates installing a plugin, having it enabled, using a skill and hitting an internal error. Match the question to the event.

**"When was a plugin added, and from where?"** Query `claude_code.plugin_installed`. It is logged when a plugin finishes installing, such as from the `/plugin` command. `marketplace.is_official` is `"true"` for an official Anthropic marketplace and `"false"` for any other, and `install.trigger` reports `"cli"` or `"ui"`.

**"Which plugins are active across our fleet?"** Query `claude_code.plugin_loaded`. Every enabled plugin produces one such event at session start, which makes it the inventory event. The install event captures only the install action.

**"Are skills being used, and who starts them?"** Query `claude_code.skill_activated`. It fires on each skill invocation, both when Claude calls the skill through the Skill tool and when a person runs it as a `/` command. Three attributes describe the invocation:

* `invocation_trigger` is `"user-slash"`, `"claude-proactive"` or `"nested-skill"`.
* `skill.source` names where the skill was loaded from, for example `"bundled"`, `"userSettings"`, `"projectSettings"` or `"plugin"`.
* `skill.kind` is `"workflow"` for a workflow skill and is absent for every other skill.

**"Is Claude Code hitting unexpected internal errors?"** Query `claude_code.internal_error`, provided your deployment emits it. Sessions that run against Amazon Bedrock, Google Cloud's Agent Platform or Microsoft Foundry never send it, and neither do sessions with `DISABLE_ERROR_REPORTING` set.